**New role assignments in Azure Key Vault take time to reach the CMEK check**

A role assignment is how Anthropic gets access to an Azure Key Vault key used for customer-managed encryption keys (CMEK). A newly created assignment may not work right away, because it can take a few minutes to come into effect. If the key is verified during that window, for example with **Verify** in the Claude Console, the check can fail. The remedy for this cause is to wait and then try the verification again.